**Questions and answers: managing existing TRES Finance rollup rules over MCP**

Rollup rules consolidate repetitive sub-transactions into daily or monthly entries. These answers follow the tres-rollup-rules skill in the TRES Finance plugin for Claude Code, which runs GraphQL through the TRES Finance MCP connector.

**Which query shows the rules?** It is `subTransactionRollupRule(limit, offset, status_In)`. The response contains `totalCount` and `results { id name interval startDate endDate nextActivationDate status rule }`. The skill begins with `{"limit": 50, "offset": 0}` and paginates when the total passes 50.

**How is a status filter written?** In title case, as in `status_In: ["Active"]`.

**Can an active rule be changed?** No edit exists for it, so it must be recreated. A PENDING rule is more flexible: it can be edited by way of `ruleId`, or deleted and created again.

**What does a deletion return?** The mutation `deleteSubTransactionRollupRules`, which takes `ruleIds` of type `[Int]!`, returns `results { deletedIds failures { ruleId reason } }`. Claude is told to list the rules beforehand, to get the user's confirmation of the IDs, and afterwards to report successes and failures with their reasons.

**Why would a deletion fail?** Typically the rule has already become active.

**Does the connector show which raw transactions went into a rollup?** It does not. That detailed breakdown is in the TRES dashboard, in the Rollup Breakdown report.